A security operations analyst copies confirmed bugs from a Markdown table into the team's issue tracker, field by field, after every review. Issue trackers, dashboards and SIEMs need structured data, and the Claude Cookbook vulnerability detection agent (Claude Agent SDK for Python, April 22, 2026) ends with a report step built for that need. It is a final `query()` call with no tools, and it converts the triaged findings into JSON that conforms to an explicit schema written into the prompt.

```python
report_json = await collect(query(prompt=REPORT_PROMPT, options=report_options))
```

`REPORT_PROMPT` holds the schema and the triaged text, `report_options` sets `allowed_tools=[]`, and `collect` is the notebook's own helper that returns the agent's reply as text. Each finding comes back with `id`, `category`, `severity`, `file`, `description` and `recommendation`. In production, the JSON should be validated with `jsonschema`, with a retry on failure.